A warehouse systems programmer sees `[agent] kickoff` in his log each time he mentions the bot, yet no answer shows up in the thread. In the Slack × Claude Managed Agents bridge from Anthropic's claude-quickstarts repository, that line shows the mention got through, so the fault lies on the return path.

He checks the ngrok log for POSTs to `/managed-agents/webhook`. If none appear, either the Anthropic workspace doesn't match his credentials or the endpoint wasn't saved. If they return 401, `ANTHROPIC_WEBHOOK_SIGNING_KEY` doesn't match.

When the log shows `chat.postMessage failed`, the error code points to the cause. `invalid_auth` means `SLACK_BOT_TOKEN` is wrong, and he should check whether he pasted an `xapp-` token where the `xoxb-` bot token belongs. `missing_scope` means the Slack app lacks `chat:write`.